**Q: My PDF code is annotated with `BetaBase64PDFBlockParam`, and it broke when I installed version 1 of the Anthropic Python package. Did I mess up the install?**

Your install is probably fine; the name changed. On the `anthropic` Python SDK 1.x, use `BetaRequestDocumentBlockParam` wherever `BetaBase64PDFBlockParam` appeared. A constant was swapped in the same release line: `READ_MAX_BYTES` gives way to `DEFAULT_MAX_FILE_BYTES`.

Both are breaking changes with mechanical fixes. Search the project for the two old names and substitute the new ones. Running `pyright` or `mypy` with 1.x installed is a good cross-check, because a type checker flags nearly every call site that an upgrade missed.